**Does anything need installing before a new deck?**

A sales manager asks Claude for a brand-new product presentation and wonders whether a setup step has to come first. Under the pptx skill in Anthropic's anthropics/skills repository on GitHub, new decks are created by writing a script that uses `pptxgenjs`, an npm package the skill lists as a dependency. The skill describes this package as preinstalled, so installation is normally skipped.

There is one condition under which Claude installs it: when loading the package fails.

```js
require('pptxgenjs')
```

The skill's wording is "install only if `require('pptxgenjs')` fails". If that call succeeds, the preinstalled copy is available and Claude can go on to write the script that generates the manager's slides. An install is the fallback for the case where the call fails.